Which permissions a federated token receives depends on a space-separated list of OAuth scopes stored on the workload identity federation rule that minted it. With an OAuth token, you can edit rules scoped `workspace:developer` or `workspace:inference` and assign either value. Going beyond those, such as granting `org:admin` or managing a rule with another scope, may call for a Console session. In the Claude API's beta Update Federation Rule request, the field that replaces this list is `oauth_scope`.